**Q: Repo is on Manual. How do I call PR Steward in? Does it work on drafts?**

In a repository whose **Steward** setting is **Manual (@claude steward)**, a person with write access can start PR Steward in either of two ways. One is to comment on the pull request:

```text
@claude steward
```

The other is to add the `claude-pr-steward-watching` label to it.

Drafts work: in a Manual repository, the comment or the label can start PR Steward on a draft pull request. The request doesn't override everything, though. Apart from drafts, the pull requests that PR Steward skips stay skipped, and neither the comment nor the label starts it on them.